`AnalyticsArtifactActivity` is an object in the Analytics reference of the Claude platform's organization API. It holds artifact-creation activity for a single bucket on a given day. Two values define the bucket: `artifact_type` and `is_shared`. One `AnalyticsArtifactActivity` object therefore describes the creation activity for one combination of artifact type and shared-or-private status on one day.